The team behind a help-desk product has agents that read tickets and agents that close them. They want to be sure that taking away the permission to close really blocks the closing tool.

On a self-hosted Claude Managed Agents deployment with Keycloak accepting its workload authorization grants, each MCP server scope has its own realm role, and the role removal test checks them. Start with a test agent whose user has every scope's role. For each role, remove only that role, call a tool that needs it, and confirm that the session's deployment log has `did not accept`. Restore the role, and the same call must work. Use a new session and a vault credential with every scope for each call.

An agent lacking a role still gets a token, and only the MCP server's audience and scope checks stop it. Repeat this test after any change to roles.